Two people at a craft beer distributor learn at the same moment that a token for their Claude Enterprise MCP tunnel turned up in an old support ticket. One administers the company's claude.ai organization. The other maintains the servers that run the tunnel stack for the inventory MCP servers. Neither knows who should move first.

The leak response divides the work by role. A person with the Owner or Primary Owner role opens the tunnel's page from **Organization settings > Tunnels** in claude.ai (https://claude.ai/admin-settings/tunnels) and handles the steps assigned to the Owner, such as revoking the token and comparing the tunnel's certificates with the expected list. Every step that doesn't name the Owner falls to the engineer who runs the tunnel stack, such as printing the certificate authority (CA) fingerprint of each install. The Owner begins immediately.